**Add and List Federation Rule Workspaces (Anthropic beta Organization API)**

Add Federation Rule Workspace and List Federation Rule Workspaces share one path in Anthropic's beta Organization API and differ by method. The `POST` adds a workspace to a federation rule, and the `GET` lists that rule's workspaces:

```
POST /v1/organizations/federation_rules/{federation_rule_id}/workspaces
GET /v1/organizations/federation_rules/{federation_rule_id}/workspaces
```

Both require an OAuth access token with the `org:admin` scope and don't accept Admin API keys.